A study coordinator learns that the sponsor's monitor is coming next week. He knows the monitor will compare database entries with charts, and he wants to know what else to have ready.

The clinical-trial-protocol skill in Anthropic's anthropics/healthcare repository lists monitoring activities for protocol Section 10.7. Besides that comparison, called source data verification, the monitor does the following:

- Reviews regulatory documents: institutional review board (IRB) approval, informed consent forms (ICFs), the principal investigator's CV, training documentation and the delegation log.
- Reviews the consent process and verifies signed consents for a sample of participants.
- Confirms eligibility for a sample of participants.
- Confirms that serious adverse events (SAEs) were reported to the sponsor and IRB within required timeframes.
- Verifies drug or device accountability records.
- Identifies protocol deviations.
- Reviews data completeness and quality.